A document that measures 10,000 tokens on Claude Sonnet 4.6 comes to roughly 13,000 under the tokenizer shared by Claude Sonnet 5 and Claude Sonnet 5.5, an increase of about 30%. The two newer models match on Claude Platform price ($2 / $10 per million tokens), context (1M) and max output (128K). They part on cache reads, where the $0.10 rate is Sonnet 5.5's and not Sonnet 5's. For 2576px high-resolution vision, effort at `low`, `medium`, `high`, `xhigh` or `max`, and near-Opus coding and agentic quality, Sonnet 5 qualifies.